**Q: Walk me through the exchange. What happens between my workload presenting its token and getting access to the Claude API under Workload Identity Federation?**

Workload Identity Federation (WIF) on the Claude Platform has a setup stage and a request stage. First, a federation rule binds an external identity to a service account, which is the Claude Platform identity that holds a workload's roles and audit trail. Then, when the workload requests access, the Claude Platform does three things:

1. It verifies the workload's signed OIDC token.
2. It matches the token's claims against your federation rules.
3. It issues a short-lived access token bounded by the service account's roles.

The service account's roles therefore set the limit on what the issued token allows.